The oss-review skill in the ip-legal plugin of Anthropic's claude-for-legal repository includes this item among its quality checks before delivery: "License text was read (not just metadata) for any copyleft or non-OSI finding." Non-OSI refers to source-available licenses such as SSPL, BUSL, Commons Clause and the Elastic License, which the skill says are not open source. Its instructions also note that package metadata can be stale and that LICENSE files can be wrong.